**Showing meeting details back in Zoom Team Chat**

A user who has asked a bot for a meeting needs its start time, duration and join link. The sample Team Chat bot in the Zoom plugin, from Anthropic's knowledge-work-plugins repository, shows them as key/value items:

```javascript
{
  type: 'fields',
  items: [
    { key: 'Start Time', value: start_time },
    { key: 'Duration', value: `${duration} minutes` },
    { key: 'Join URL', value: meetingData.join_url }
  ]
}
```

This `fields` element is the second of three entries in the `body` array, after a `message` element and before an `actions` element holding buttons. Passed to `sendChatbotMessage`, the whole confirmation is titled by `head: { text: 'Meeting Created' }`.